**The `ssh_port` parameter**

`ssh_port` gives the port for the connection in a Claude Desktop SSH link, which is a `claude://code/new` link that opens the page for starting a Claude Code session on a remote host. The value is a port number from 1 to 65535. The parameter is optional, since `ssh_host` is the only one that a link must have. SSH links require Claude Desktop v2.110.0 or later.

```text
claude://code/new?ssh_host=build.example.com&ssh_port=2222
```